Volunteers who moderate a gaming forum talk through reported posts with an assistant, and long sessions are condensed along the way. Whenever a summary fails to arrive, the app blocks the chat and retries in a loop, leaving the moderator waiting.

Two outcomes of on-demand compaction (Claude API beta, header `compact-2026-09-04`) call for moving on. A `stop_reason` of `"refusal"` means the request was declined; the summarization call is under the same safeguards as other requests, and `stop_details` names the policy category behind the refusal. A `stop_reason` of `"end_turn"` means the call returned no text. Both arrive as a 200 with empty `content`.

For either value, the app should continue without a summary: keep the existing `messages`, send the moderator's next turn as usual, and compact at a later point. Each such call is still billed and is reported in `usage.iterations`.